**Deduplicating on trace ID alone removed real spans**

*To get rid of repeats in our Claude OpenTelemetry export, I kept one row per trace ID. Now most of my model request spans are gone. How should I have done it?*

Use the trace ID and the span ID together. A trace is the full record of one request through your system, and a span is a single step in it, so many different spans share one trace ID. Keeping one row per trace discards legitimate steps.

Repeats do happen: a Claude span can arrive more than once, for example when a delivery is retried. Rows with the same trace ID and span ID are the same span, so count it once. You need this step only if your observability platform doesn't remove duplicates itself.